**Two consequences of `match.condition` being response-only**

`match.condition` can be read but never set through the Claude Tag API, a beta for Claude Enterprise organizations only. It's a string holding an extra Common Expression Language (CEL) condition on a domain entry, a Bundle's allow or block rule, and it's `null` when there is none. Two rules follow. An entry that has a condition is read-only, so the API can't update or delete it. An entry that was read and is then sent back as an update must contain only `match` and `action`, with `match.condition` left out.